This message from the Claude API means that the organization's credit balance is exhausted:

```text
Your credit balance is too low to access the Anthropic API. Please go to Plans & Billing to upgrade or purchase credits.
```

A Claude Console organization linked to a Max, Ultra, or Team plan receives it after its monthly API credits are spent and no purchased credits remain. Requests work again once the next monthly credits arrive or credits are purchased on the Console Billing page.